Before approving a trial, an engineering manager wants to know which parts of Claude for Manufacturing will touch his team's design software and what each one does there.

The plugin's CAD adapter reference, `cad-adapter.md`, has three callers. The first is the `design-space-explore` skill, which makes variants of an existing model. The second is step 7 of the `rfq-to-quote` skill, its design step, which builds, adapts or imports a model for a job being quoted. The third is the CAM (computer-aided manufacturing) path of the `quote-build` skill. That path produces setups, operations, toolpaths and machining time, and it works on the model that `rfq-to-quote` built and the estimator confirmed. All three go through the same adapter, and Fusion is the backend it reaches today.